The Apache License, Version 2.0, with the notice "Copyright 2026 Anthropic PBC.", governs Anthropic's GitHub repository of legal agents, skills and connectors. Anyone who wants to contribute makes a fork, edits it and opens a pull request. The files involved are markdown and JSON, which the README says is what everything there consists of. The repository is Claude for Legal, found at anthropics/claude-for-legal.